A moving company's engineer rewrites an SDK script as `ant` CLI commands. The job's access covers three workspaces, and adding `--workspace-id` to the commands makes no difference to how it authenticates.

In Claude Platform's Workload Identity Federation, `ANTHROPIC_WORKSPACE_ID` is required only when the federation rule is enabled for all workspaces or for more than one, as here. The SDK passes that variable into the token exchange. The `ant` CLI differs: it passes the workspace into the exchange only through a federation profile, and `--workspace-id` never reaches the exchange.

The engineer gives the CLI a federation profile that sets `workspace_id` and sets `ANTHROPIC_PROFILE` to that profile's name. The chosen workspace doesn't narrow administrative access, because the `org:admin` endpoints of the Admin API ignore the binding.